Hannah's script approves Claude's request to delete `node_modules`, but she would like the approval remembered as a standing rule. So far she has been editing her settings file by hand after each approval.

A Claude Code `PermissionRequest` hook can make that change itself. When it allows a request, it can return `updatedPermissions` in its `decision`: an array of permission update entries that change permission rules, the permission mode, or working directories. The field is for `"allow"` only. The hook's optional `permission_suggestions` input field uses the same entries, so Hannah's script can return one as is:

```json
{
  "hookSpecificOutput": {
    "hookEventName": "PermissionRequest",
    "decision": {
      "behavior": "allow",
      "updatedPermissions": [
        {
          "type": "addRules",
          "rules": [{ "toolName": "Bash", "ruleContent": "rm -rf node_modules" }],
          "behavior": "allow",
          "destination": "localSettings"
        }
      ]
    }
  }
}
```

This entry saves an allow rule to `.claude/settings.local.json`.